Ticket sales for a stadium tour open at noon, and a fan-chat service written in async Python expects a flood of simultaneous questions for Claude. The team asks whether the networking layer under their Claude API client can be swapped for one aimed at heavy concurrency.

It can. The async client in the Anthropic Python SDK, `AsyncAnthropic`, uses the httpx2 backend by default. For high-concurrency async workloads the alternative is the aiohttp backend, which needs an optional extra to be installed:

```bash
pip install "anthropic[aiohttp]"
```

Installing the extra is the first of two steps. The second is to pass `DefaultAioHttpClient` to the client in place of the default backend:

```python
from anthropic import AsyncAnthropic, DefaultAioHttpClient

async with AsyncAnthropic(http_client=DefaultAioHttpClient()) as client:
    ...
```